**Where `billing_policy` goes**

`billing_policy` was set on individual requests to `/v1/messages` or `/v1/chat/completions`, and it chose who paid for the Claude usage. It came with Linked billing, a beta that Anthropic launched on November 17, 2026 (beta header `user-profiles-billing-2026-10-01`) so that an app's customers could pay through their own Claude organization. The developer set it once the customer had linked that organization. Linked billing worked for customers whose organization pays Anthropic directly for API usage.